An engineering manager, Hiroshi, has to explain to his team why their IDE vendor added an agent from another company when it already had one of its own. Anthropic's case study on JetBrains names three influences on the decision to integrate Claude Agent. First, JetBrains' internal benchmarks consistently showed Claude's superior performance in code generation, documentation and refactoring tasks. Second, after launching its own agent Junie in April 2025, JetBrains saw strong developer demand for an open AI ecosystem. Third, Claude Code, Anthropic's coding agent, was gaining traction as a leading standalone agent. Hiroshi should present the benchmark result as JetBrains' own internal finding, as reported in the case study, which gives no scores and does not name the Claude model tested.